**A failed scope-list request in the Claude Tag console**

When the admin page for Claude in Slack, `claude.ai/admin-settings/claude-tag`, fails to fetch your scope list from Claude's backend, nothing in your configuration is lost and your Slack permissions aren't the cause. The wording of the error depends on where you are. The **Claude's access** tabs show "Couldn't load Claude's access. Try again." next to a **Retry** button. The **Slack** page and individual workspace or channel pages show the Claude Tag banner "Couldn't load Slack scopes. Reload the page to try again."